**Extended thinking and its cost in Claude Code**

Extended thinking is the reasoning Claude does while working on a request. Claude Code turns it on by default because it significantly improves results on complex planning and reasoning tasks. That benefit has a price. Thinking tokens are billed as output tokens, and depending on the model, the default thinking budget can reach tens of thousands of tokens for a single request.

Three controls reduce this spend, and they do not all work everywhere.

The effort level is the general-purpose control. For simpler tasks, a user lowers it with the `/effort` command or from within `/model`.

The second control switches thinking off entirely in `/config`. Whether this is possible depends on the model and the provider, so it is worth confirming that a given combination allows it before planning around it.

The third control is the `MAX_THINKING_TOKENS` environment variable, which lowers the budget on models that have a fixed thinking budget:

```text
MAX_THINKING_TOKENS=8000
```

Adaptive-reasoning models ignore nonzero budgets. On such a model, the value above has no effect, and effort levels are the way to reduce thinking costs.

In practice, the choice follows from the model in use. Someone on a fixed-budget model can lower effort, lower the budget with the variable, or both. Someone on an adaptive-reasoning model adjusts effort. Turning thinking off is an alternative only where the model and provider permit it.